**Onboarding lesson: clean inputs first, then look for the cheapest passing cell**

New engineers on a Claude API migration often want to start by comparing models. In an eval-driven cost search, after confirming that prompt caching is healthy, the next job is an audit. Run the `prompt-audit` procedure on the existing prompt and compare the request parameters with the current API surface. Do both before taking any measurement you plan to keep. The work is cheap and happens once.

The reason lies in what the next step is looking for. You will arrange model tiers in rows and effort notches in columns, and register a quality floor in advance. Because quality rises weakly along both axes, passing cells form an upper-right region, and the cheapest of them lies near its lower-left edge. A staircase walk follows that edge cell by cell. It needs trustworthy scores to tell which cells pass and trustworthy costs to tell which is cheapest.

A dated prompt damages the scores. Newer Claude models take legacy scaffolding more literally, which can put models in the wrong order and can raise cost too. One measured migration kept a heavily dated, extended prompt, and the upgrade alone left accuracy almost unchanged.

Legacy parameters damage the costs. A successful response does not prove that a request is clean: the period-correct legacy thinking configuration runs on every model and inflates spending without crashing. A rejected setting at least stops the run, whereas this one gives you no prompt to investigate, so look for it deliberately during the parameter check.